`session.status_idled` webhooks in Claude Managed Agents report a session that is awaiting input or is paused at its session budget. Their `data` object has five fields. `type` names the event, `session_id` identifies the session, and `organization_id` and `workspace_id` identify the organization and workspace. The fifth field, `id`, repeats the session ID and is deprecated.

```json
"data": {
  "type": "session.status_idled",
  "id": "session_01XYZ...",
  "session_id": "session_01XYZ...",
  "organization_id": "8a3d2f1e-...",
  "workspace_id": "c7b0e4d9-..."
}
```